**An edited tool list, a dropped message, a reordered block**

A rewritten `system` prompt, altered `tools`, content added or taken away, or an earlier thinking block omitted or moved can each invalidate thinking that `claude-opus-5-5` produced earlier in a conversation. Whichever edit is responsible, it lies somewhere before the first thinking block that the Claude API names. When the API is able to tell, it says which kind of change it found, or which message or block first differs, inside the 400 error "The block is bound to a different conversation". Use that description for debugging only. A string match on it is fragile, because the sentence may be worded differently later.